# How to update an internal Claude Desktop user guide for the December 2026 releases

An organization's own guide to Claude Desktop may describe menus and buttons that moved or disappeared. Work through these edits; all but the last apply to third-party (3P) deployments.

1. **Redirect mentions of the Cowork page in Settings.** Version 19.9903.0 (2026-12-10) removed it. Its settings moved under Desktop app, and Global instructions moved to Your Claude.
2. **Delete the quick task instructions.** The Quick task button, the "Open as quick task" option and its keyboard shortcut were all removed in v19.9903.0.
3. **Rewrite the sidebar grouping tip.** Group by > Project left the Claude tab's sidebar as of 19.9903.0. Tell readers to pin a project when they want its tasks shown together there.
4. **Refresh setting names, and leave keys alone.** In v19.28495.1 (2026-12-15), some settings in the app, the Setup window and the Admin Console were renamed to speak of tasks, for example Allow tasks and Task retention period. Configuration keys kept their names, so any appendix that lists keys stays correct on this point while the on-screen labels need changing.
5. **Check the chat chapter.** As a general change rather than a 3P one, v19.9903.0 reverted the Edit button on messages that wait for Claude's reply in a chat. Review any step that relies on that button.